Picture a tool whose description embeds a live listing that is regenerated before each Claude API call. The name never varies, but the text does, and preserved thinking, which requires an unchanged conversation ahead of each replayed `thinking` block, counts that as an edit. Dates, versions and refreshed tokens in a description or schema have the same effect. Saving the definitions as originally sent and resending those copies for the whole conversation prevents it. In `prefix_diff.py` output the symptom is `tools: X description changed at char N`, and the pattern is `tool_schema_changed`.